**Q: Can we leave the integrations until later in a Claude Cowork rollout? I assume the pre-built plugins work just as well without our data.**

They don't, according to Anthropic. Its guide "Deploying Claude across your organization" advises connecting systems and data sources early, because the pre-built plugins are much more useful when they use real data and have organizational context. It gives the example of a sales plugin that reads your most critical Salesforce dashboard, which it calls "categorically more useful" than one that doesn't. Connections also matter for the guide's adoption levels: connected systems are what make Level 1 possible, and without them users stay stuck at Level 0, which is chat. The Month 1 plan therefore includes connecting 1-2 core systems.